Being host or co-host, holding local recording permission granted by the host, or joining with an OAuth app privilege token: any single one of these qualifies an SDK user, but only when local recording is also enabled for the meeting. Together these form the permission rule for Raw Recording, the Zoom Windows Meeting SDK method of capturing raw video and audio, as written in the guide that comes with the Zoom plugin for Claude.